Aisha works in a very large monorepo. Her team already keeps a pre-built index of every file, and she has been searching it in another terminal, then pasting paths into Claude Code, because she prefers its results to what she gets after typing `@`.

The `fileSuggestion` setting in Claude Code removes that step. It runs a command of her own to supply `@` file path autocomplete in place of the built-in file suggestion:

```json
{
  "fileSuggestion": {
    "type": "command",
    "command": "~/.claude/file-suggestion.sh"
  }
}
```

With the key unset, which is the default, Claude Code uses the built-in suggestion, based on fast filesystem traversal. A large monorepo like Aisha's may do better with project-specific indexing such as a pre-built file index, so her script can query the index that her team maintains.